Before signing multi-year contracts, larger-scale customers and institutional buyers want to see support infrastructure, documentation and reliability guarantees, and once the deal is signed they hold the startup to those commitments. This moves the technical challenge away from the codebase, where it sat in the first three stages, to what surrounds it. Anthropic's guide "The Founder's Playbook: Building an AI-Native Startup" covers the shift under the Scale-stage challenge it calls scaling technical operations.